Before loading any data, Lin, a data engineer, needs to design a warehouse table for details about artifacts made in Claude chats. She wants one column per field that the lookup will return.

Those details come from the Claude API compliance endpoint `GET /v1/compliance/apps/artifacts/{artifact_version_id}`. A successful call returns status 200 and a JSON object with eight fields: `id`, `artifact_type`, `claude_chat_id`, `created_at`, `md5`, `size_bytes`, `title` and `version_id`. With placeholder values, the shape is:

```json
{
  "id": "id",
  "artifact_type": "artifact_type",
  "claude_chat_id": "claude_chat_id",
  "created_at": "2019-12-27T18:11:19.117Z",
  "md5": "md5",
  "size_bytes": 0,
  "title": "title",
  "version_id": "version_id"
}
```

Lin creates eight columns to match. She adds none for the artifact text, because this endpoint returns metadata only and the text comes from the sibling `/content` endpoint.